`docker` is listed among the tools of Claude Managed Agents (beta) cloud sandboxes with a caveat: its availability is limited. Other pre-installed command-line utilities include `git` for version control, `curl` and `wget` as HTTP clients, `jq` and `yq` for JSON and YAML, `tar`, `zip` and `unzip` for archives, and the terminal multiplexer `tmux`. Builds use `make` and `cmake`, and `ripgrep` (`rg`) searches files. Text work is covered by `sed`, `awk`, `grep`, `vim`, `nano`, `diff` and `patch`.